A teammate forwards a results page for a subtitle-translation tool, and the latest row beats every earlier one. The reviewer wonders whether the eval had finished when the page was made.

How to tell depends on which report builder of the `/claude-api hillclimb` workflow produced it. The full viewer, `build-report.mjs`, flags an unfinished round openly, badging it as a partial `N/M cases` run. The lite builder, `build-report-lite.mjs`, shows no badge. Its only clue is a lower case count for that round, so the reviewer has to compare the count with the complete rounds.

If either sign appears, the score reflects just the cases that had landed at build time. Such a page should not be published from either builder. The teammate waits for the round's runner to exit and rebuilds the report on `.claude/hillclimb/<flow>/`.